**`tools` array companions for the browser use tool**

The `tools` array of a Claude Messages API request can hold the browser use tool (`browser_toolset_20260801`) together with your custom tools and other Anthropic-provided tools. Any version of the computer use tool may join them, as long as the chosen model accepts that version. Browser use and computer use remain independent of each other. Coordinates in browser calls are measured in viewport pixels, whereas coordinates in computer calls are measured in pixels of the desktop screenshot.